An elevator-maintenance firm's log summarizer gets tuned by a script that fires one prompt with `-p` and exits. The eval was started in the background, as in the developer's interactive sessions, and it never produced full results.

The mode explains it. For `/claude-api hillclimb`, which improves a Claude-powered app against a fixed eval, background work is stopped when a one-shot headless `-p` run ends. In that mode the eval runs in the foreground.

Being headless is not what decides it, though. An SDK session that stays open is headless too, and there the eval launches in the background as usual: one `Bash` call running the eval command, with `run_in_background: true` and a `timeout` that covers the run, normally at most 7200000 ms.